A platform lead at a regional bank is preparing a short briefing for his managers. He wants an example of a large financial company explaining, in its own words, why it picked an AI model for its developers.

Anthropic's Claude Code for Enterprise page carries a customer quote about Citi: "Citi chose to leverage Claude as part of its AI powered Developer Platform because of its advanced planning and agentic coding capabilities, focus on safety and reliability, and compatibility with our workloads."

The quote gives three reasons. The first is Claude's advanced planning and agentic coding capabilities, the second is its focus on safety and reliability, and the third is its compatibility with Citi's workloads. These are the customer's stated reasons, published by Anthropic, and the briefing should attribute them that way.